Priya maintains a small open-source tool and sent it to Anthropic last week for listing in the Claude directory. Since then she has refreshed her inbox every morning, unsure whether anyone is looking at it or whether she missed a step.

The place to look is the developer portal at claude.ai/directory/manage. After a plugin bundle or an MCP connector is submitted to the directory, the portal shows one status for each submission. That status answers Priya's question: it tells her whether Anthropic is working on the submission, whether the submission is waiting on her, or whether it is already live.

She should not plan around a specific turnaround, because review time for directory submissions isn't fixed. Reading the status tells her who acts next.